**What do fancier Text to SQL prompts cost with Claude?**

*I'm tempted to stack everything: examples, reasoning, retrieval, the lot. Before I do, how much slower and pricier does that get?*

In the recorded evaluation in the Claude Cookbook guide "Text to SQL with Claude" (September 23, 2024), each added technique raised latency, tokens and cost for both Claude 3 Haiku and Claude 3.5 Sonnet. The fullest setup combined RAG (retrieving relevant schema), few-shot examples and chain-of-thought reasoning. For Claude 3.5 Sonnet, moving from the basic prompt to that setup changed the recorded values as follows:

- Average latency rose from 1887 to 4614.
- Average tokens rose from 309 to 984.
- Cost rose from 0.020 to 0.050.

Its pass rate went from 88.9% to 100% across the same change. These numbers come from older models, so run `promptfoo eval` to measure current ones.